Two Salesforce `Opportunity` fields are never written during a deal cleanup, only flagged: `StageName` and `Amount`. The same cleanup also reads `NextStep`, `CloseDate` and `LastActivityDate`, where a null value signals that no activity has ever been logged. Access goes through a three-step flow, discover → describe → dispatch_readonly, set out in `salesforce-fields.md`. These rules are the Salesforce mapping of the cleanup checklist in `crm-autopilot`, a skill of Anthropic's small-business plugin.